**Q: I auto-approve tools whose names start with `mcp__mytools__`, since `mytools` is my in-process server. Good enough?**

No. In the TypeScript Agent SDK, base trust decisions about an MCP server on `source`, not on `name` or the `mcp__<server>__` tool-name prefix. `source` is a field of `McpServerProvenance` (v0.3.274 or later), delivered as `mcp_server` on hook inputs and as `mcpServer` in the `CanUseTool` options. Only an in-process server that your application registered reports `sdk`.

```typescript
type McpServerProvenance = { name: string; source: string; built_in?: true };

function isOwnServer(server?: McpServerProvenance): boolean {
  return server?.source === "sdk";
}
```

Take care when displaying names as well. For any source other than `sdk`, `name` is untrusted text, so escape it before you show it in a permission dialog or anywhere else.